**Growing one request in four commits: a Rust style-guide checker**

A command-line tool sends drafts to `claude-opus-5-6` and checks them against a long house style guide. It uses the Claude API Rust SDK (the beta `anthropic` crate), starting from a `client` and a `params` of type `anthropic::types::messages::MessageCreateParams`.

**Commit 1, adaptive thinking at high effort.** The types come from the regular messages module, and the call stays on `client.messages()` with no beta client and no `add_beta()`.

```rust
use anthropic::types::messages::{EffortLevel, OutputConfig, ThinkingConfigAdaptive, ThinkingDisplayMode};

let params = params
    .thinking(ThinkingConfigAdaptive::new().display(ThinkingDisplayMode::Summarized))
    .output_config(OutputConfig::new().effort(EffortLevel::High));
```

`ContentBlock`, used to read thinking in the reply, lives in that module too. A change of model calls for rechecking both settings, since accepted values vary by model.

**Commit 2, prompt caching for the guide.** The guide becomes a cache-marked system block, and the tool logs how many input tokens were read from the cache.

```rust
use anthropic::types::messages::{CacheControl, TextBlockParam};

let system = TextBlockParam::new(style_guide).cache_control(CacheControl::ephemeral());
let message = client.messages().create(params.system([system])).await?;
println!("Read from cache: {:?}", message.usage.cache_read_input_tokens);
```

**Commit 3, a one-hour cache lifetime.** Only the argument to `cache_control` changes:

```rust
let system = TextBlockParam::new(style_guide)
    .cache_control(CacheControlEphemeral::new().ttl(CacheControlEphemeralTtl::OneHour));
```

**Commit 4, a comment on the alternative.** The SDK also accepts the setting on the request as a whole. `params.cache_control(CacheControl::ephemeral())` caches up to the last cacheable block. The tool keeps the block-level form because it names the style guide directly.